**Q: My understanding is that with inference hooks in Claude Enterprise, Claude itself judges what's too sensitive and blocks it. Is that right?**

No. The decision belongs to the organization's own data loss prevention (DLP) server, which makes the call to block or allow content. Claude's role is enforcement: it applies the server's decision in real time and blocks unapproved content before that content reaches Claude. The work is therefore split, with the organization's server deciding and Claude carrying out the result. Anthropic described this arrangement when it announced inference hooks on August 5, 2026, in beta for Claude Enterprise customers.